**Handover note: the product-blurb worker (Anthropic Python SDK, async)**

You are inheriting a small Python worker that asks Claude for shop blurbs. Its core looks like this:

```python
import os
import asyncio
from anthropic import AsyncAnthropic, DefaultAioHttpClient


async def main() -> None:
    async with AsyncAnthropic(
        api_key=os.environ.get("ANTHROPIC_API_KEY"),
        http_client=DefaultAioHttpClient(),
    ) as client:
        message = await client.messages.create(
            max_tokens=1024,
            messages=[{"role": "user", "content": "Write a blurb for a ceramic mug."}],
            model="claude-opus-5-6",
        )
        for block in message.content:
            if block.type == "text":
                print(block.text)


asyncio.run(main())
```

**Client class.** Of the two clients in the `anthropic` package, we use `AsyncAnthropic`. The synchronous `Anthropic` class accepts the same `messages.create` arguments. The async version is awaited within an `async def` function that `asyncio.run(main())` starts.

**HTTP backend.** The `http_client` argument selects `aiohttp`. Import `DefaultAioHttpClient` from `anthropic`, and keep the requests inside the `async with` block.

**Output.** The blurb arrives in `message.content` as content blocks. The worker checks each block's type and prints `block.text` only when the type is `"text"`.

**Local key.** For development, place `ANTHROPIC_API_KEY="my-anthropic-api-key"` (with your real key) in a `.env` file and use python-dotenv, which keeps the key out of source control.

**If the key changes.** A personal or service account key that is scoped to the organization brings an extra requirement: requests must carry the workspace ID in the `anthropic-workspace-id` header. The SDK has a per-request option for selecting the workspace, and the code above doesn't use it yet. API keys aren't the only route either, as Workload Identity Federation is also an authentication option.